**Q: A coworker told me to add `--ssl-revoke-best-effort` to curl so Claude Code would install on Windows. Doesn't that just switch off revocation checking? Seems risky.**

It relaxes the check without turning it off. A revocation check asks whether a server's certificate has been revoked, and on some networks, often behind corporate firewalls, that lookup is blocked, so curl fails with `CRYPT_E_NO_REVOCATION_CHECK` or `CRYPT_E_REVOCATION_OFFLINE`. In best-effort mode, curl carries on when the revocation server is unreachable. If a certificate is known to be revoked, curl still refuses it. Browsers treat revocation the same way. For the Claude Code installer, add the flag to the Command Prompt command that downloads `install.cmd`:

```batch
curl --ssl-revoke-best-effort -fsSL https://claude.ai/install.cmd -o install.cmd && install.cmd && del install.cmd
```